The Claude API, Claude Platform on AWS, and Claude Models on Google Cloud (Anthropic managed) have identical support for dynamic workflows, the Claude Managed Agents feature that lets an agent write and start a program that runs many agents. On each of the three platforms, the API that supports the feature is Managed Agents, the status is beta, and the coverage is listed as all models.